**After creating a plugin through the API, do I need a second call to make that first build live?**

Not to make it the served version. In the Claude Enterprise Plugins API, this request creates the plugin and serves its first build:

```
POST /v1/organizations/plugins
```

Read `latest_version_id` from the response to get that version's ID, and store it for later steps such as pinning.

Where the plugin lands depends on `marketplace_id`. Supply the ID of a `manual` marketplace to upload there; omit the field and the library marketplace is used.

Served doesn't mean visible, however. The new plugin inherits its marketplace's default installation setting, which is `not_available` (hidden from members) unless someone has set a default.